**Q: On a default Windows srt install, where does an HTTP request to localhost actually go?**

It goes to the sandbox's proxy. By default, loopback is closed in Anthropic Sandbox Runtime (srt) on Windows (alpha), meaning `network.allowLocalBinding` is off and sandboxed commands can connect on `localhost` only to the sandbox's own proxies. In that mode the sandbox sets no `no_proxy` variable, so no hosts are exempted from proxying. HTTP clients therefore send `localhost` requests to the proxy like any other request, and the domain allowlist decides whether they go through.